**Cloud sandbox versus self-hosted sandbox in Managed Agents: what's the actual difference for the software my agent sees?**

The difference is who supplies the machine and its contents. In Claude Managed Agents (beta), a `cloud` environment gives the agent an isolated Linux container on Anthropic-managed infrastructure. Programming languages, databases and utilities are already installed there, so the agent can use them right away with no install step.

A self-hosted sandbox runs on your infrastructure and contains whatever your worker provides. The cloud sandbox's specifications do not carry over to it: the pre-installed software such as PostgreSQL 16 or Playwright, Ubuntu 24.04 LTS, and the limits of up to 8 GB of memory and 10 GB of disk all describe `cloud` environments only.